**Does the clinic drafting skill point to any ethics guidance on using AI?**

It cites one opinion. The output of the `/legal-clinic:draft` skill, in Anthropic's claude-for-legal repository, ends with a reference to ABA Formal Opinion 512 (2024), which the skill describes as requiring competence, supervision and verification when generative AI is used. The skill then ties its own design to that description: "This draft is designed to be supervised and verified — it is not designed to be trusted without that." The citation follows the output's notice that a licensed supervising attorney reviews and signs off on the draft before it leaves the clinic.